**Q: My Agent Battle event server is deployed. How do attendees' clones find it without me handing out config?**

You record it in the repository itself. For Agent Battle, Anthropic's Claude Managed Agents workshop, the host edits `.env.event` in the public `cwc-workshops/agent-battle` repo, then commits and pushes. The runbook's example is:

```bash
EVENT_URL='https://agent-battle-tokyo.fly.dev'
LEADERBOARD_KEY='devkey'
MC_SEED='611578087908456433'        # any number; same for everyone
```

`EVENT_URL` is the address your deploy produced, and `MC_SEED` can be any number as long as everyone shares it. After the push, anyone who clones the repo gets these settings automatically. Participants export only three things of their own: `ANTHROPIC_API_KEY`, their `PARTICIPANT` name and `MINECRAFT_EULA=accept`.